**Approved (plugin bundle status)**

**Approved** on a plugin bundle in the Claude directory's developer portal means that the version passed but isn't live yet. The status card says who publishes it, which is one of three parties: an Anthropic reviewer, the developer, or the directory by itself. **Approved** doesn't mean people can install the plugin. Installation becomes possible only once the status is **Published**.